**As the marketplace owner, what's on my checklist for a company-wide Claude Code plugin rollout, and what do employees need?**

You have three jobs. Keep the `marketplace.json` catalog in a repository that only the company can read. Send people the add command that matches your host, such as `/plugin marketplace add your-org/your-marketplace` for GitHub, or the full URL for another git host. Then tell them what they need on their machines.

Each person needs read access to the private git repository, and the credentials must already be stored on their machine, because Claude Code runs `git` with interactive prompts turned off. If no administrator is handling managed settings, they also run the add and install commands themselves.